Managing users is one of the data room tasks that a Claude marketplace listing says can be handled through natural conversation with Claude. The listed tools that match it are `add_users_to_project` and `delete_users`, while `create_group`, `delete_groups` and `get_group_details` cover groups. These five tool names come from the marketplace page for Ideals, the plugin that lets users search, manage and update their Ideals project from Claude.